**Disconnect (Claude Tag workspace pairing)**

**Disconnect** revokes a Claude Tag pairing, the link between a Slack workspace and a Claude organization that lets `@Claude` run there. Go to **Claude's access > Channels > Slack**, and under **Connected workspaces** on the **General** tab click **Disconnect** on the workspace's row. Type the workspace's name to confirm, then click **Disconnect**. This deletes the workspace's Claude data and can't be undone. While **Enable Claude Tag in Slack** is off, the same list appears under **Claude Tag in Slack** in Claude Tag admin settings.